**Q: I write everything from RFP responses to Slack messages. How does the Brand Voice plugin decide how buttoned-up each one should be?**

Tribe AI's Brand Voice plugin for Claude Cowork handles this through formality, one of the three dimensions in its tone model. Formality has three levels. High formality shows in complete sentences, industry terminology and a structured format, and it suits proposals, RFPs and enterprise comms. Medium formality is clear and professional but conversational, and it covers most emails, presentations and blog posts. Low formality uses casual language and contractions and lets personality show through, which fits social media, internal comms and Slack. Your RFP responses would be High and your Slack messages Low.